Every new turn gives a self-hosted Claude Managed Agents server a chance to retry most connections that failed earlier, and that is the first thing to try when an agent's tools have gone missing. Fix the underlying connection or authentication problem, then message the session to start a turn. When the tool provider runs inside your own network, also verify that your server may reach a private address. The tools disappeared because a session carries on without the tools of an MCP server that it can't reach.